The freight-planning agent at a logistics startup crashed when a quick address lookup raised an exception. A route calculation that had just finished after minutes of work never reached Claude.

This agent uses async tools on the Claude Messages API, where slow calls are first answered as running and their final results arrive later. Leaving the loop on a tool's exception loses Claude's response and the late results already collected. A missing input, an unknown tool name or an exception should instead become a `tool_result` with `"status": "failed"`. In this Python code, `first_result` is the function that runs or starts a tool:

```python
try:
    first_results.append(first_result(call.name, call.id, call.input))
except Exception as error:
    first_results.append({"type": "tool_result", "tool_use_id": call.id,
                          "content": f"{type(error).__name__}: {error}", "status": "failed"})
```

The block can't also have `is_error`, since a `tool_result` with `status` doesn't allow both.